Priya runs endpoint management at a logistics firm. Her team pushes one Claude Code policy from the server and another through device management, and she notices that Claude Code reads most keys from only one of them. She wants every policy her organization delivers to count.

Claude Code offers `managedSourcesBehavior` for this. She sets it to `"merge"` in the highest-ranked managed source she deploys, and also in the MDM profile of any machine that doesn't receive server-managed settings. It requires Claude Code v2.1.242 or later.

```json
{
  "managedSourcesBehavior": "merge"
}
```

There is a risk. Merging adds a lower source's list entries, such as `permissions.allow` rules and hooks, to the policy. Priya should turn it on only when developers can't create or edit an MDM policy or managed settings file on their machines.